**Pausing one thread or all threads of a Managed Agents session**

Stopping a single thread's work in a Managed Agents session means naming that thread in `session_thread_id` on the interrupt. Leaving `session_thread_id` out widens the effect: a multiagent session has all of its non-archived threads interrupted, and a single-agent session has just its primary thread interrupted. Either way, agent execution pauses and the user regains control. The event that does this in the Claude API's beta Managed Agents sessions has the type `user.interrupt`.